**`Makefile` defaults and `.github/workflows/` changes**

The `Makefile` environment variable defaults and the `.github/workflows/` directory are the two places in Anthropic's archived `riv2025-long-horizon-coding-agent-demo` where a change needs neither a Docker image rebuild nor a CDK deploy. GitHub Actions picks up workflow edits from the `main` branch. Changed environment variable defaults in the `Makefile` are applied with one command:

```bash
make update-runtime-env
```